# Reference card: three ways to install the `ant` CLI

`ant` is the command-line tool for Claude Platform. Developers starting with Agent Skills in the Claude API install it to sign in or to run CLI examples. Agent Skills are extensions that give Claude specialized expertise for tasks such as creating documents.

## Have these first

- A Claude Console account, created or signed in to at platform.claude.com.
- Either a client SDK for your language, or `curl` together with `jq`.
- Basic familiarity with making API requests.

## Routes by platform

| Route | Where it applies | Condition |
|---|---|---|
| curl script | macOS, Linux, WSL | On Windows, run it inside WSL |
| Homebrew | macOS | Uses the `anthropics/tap/ant` formula |
| `go install` | Building from source | Go 1.26.11 or later |

## Commands

The curl script:

```bash
curl -fsSL https://platform.claude.com/install/ant.sh | sh
```

Homebrew:

```bash
brew install anthropics/tap/ant
```

From source:

```bash
go install github.com/anthropics/anthropic-cli/v2/cmd/ant@latest
```

## Cautions

After a source build, the `ant` binary sits in `$(go env GOPATH)/bin`. When that directory is absent from your `PATH`, append it:

```bash
export PATH="$PATH:$(go env GOPATH)/bin"
```

Windows users can install `ant` in Windows Subsystem for Linux (WSL) by running the curl command there. A sign-in made with the CLI inside WSL comes with one condition: the code that calls the Claude API should also be run inside WSL, because that is how it locates the sign-in.